**Q: We're moving our Claude Managed Agents workload from a cloud environment to a self-hosted sandbox. The vault env-var credential that our CLI relies on will carry over, right?**

It won't. Vault `environment_variable` credentials, where the shell holds a placeholder and the real secret is substituted at egress, are not yet supported in self-hosted sandboxes.

Turn the secret-requiring API or CLI call into a custom tool. The agent declares the tool without credentials. Your orchestrator, the process reading the session's SSE stream, watches for an `agent.custom_tool_use` event whose `evaluated_permission` is `'allow'`, runs the call with its own credentials, and returns the output in a `user.custom_tool_result` event. Don't bridge the gap by pasting the key into a prompt or message, because it would be readable via the API for the session's life.